**A developer on my team sent me a screenshot from her SSH session: shell commands on her Linux box "are running outside your organization's sandbox, which couldn't start." What broke?**

That Claude Desktop message matches the `reason` value `cannot_start`, which is what your collector receives for the event. The sandbox is turned on for the remote host but isn't running. One example cause is a Linux host that lacks Claude Code's sandbox dependencies. Check the host first, then install the dependencies on it and have her start a new session. Until that's done, treat her shell commands as unsandboxed. Claude Desktop performs this check of your policy's sandbox in version 2.26454.0 or later.